Mei runs a hosted Model Context Protocol (MCP) server for a recipe catalog. Clients poll it every minute to see whether its tools changed, and she would rather push the news over HTTP.

The `subscriptions/listen` RPC from SEP-2575, the Final MCP proposal created 2025-06-18, fits this. It replaces the earlier HTTP GET endpoint, which the proposal removes. The client sends a `SubscriptionsListenRequest` via `POST`, and the server responds with an open SSE (server-sent events) stream using `Content-Type: text/event-stream`. The first JSON-RPC message on that stream MUST be a `SubscriptionsAcknowledgedNotification`, which lists the notification types the server agreed to honor:

```json
{
  "jsonrpc": "2.0",
  "method": "notifications/subscriptions/acknowledged",
  "params": {
    "notifications": { "toolsListChanged": true }
  }
}
```

Mei's handler writes this acknowledgment before any other message. SEP-2575 preserves the accepted design only, so the current MCP specification decides what is required today.